**Does the Anthropic CLI work with Google Cloud?**

*Our team uses Claude through Google Cloud, and I had the impression that the `ant` tool had no support for that. Am I out of date?*

You are. Version 1.39.0 of the Anthropic CLI (`ant`), released 2026-10-07, added support for Claude Platform on Google Cloud. Your impression matches earlier versions, so install 1.39.0 or later before you try it.

Support for other cloud platforms came in separate releases. Version 2.6.0 (2026-11-04) added Microsoft Foundry support, and version 2.15.0 (2026-12-01) added signing in to Amazon Bedrock with `--bedrock-region`. For Claude Platform on Google Cloud, the version to remember is 1.39.0.